**Legacy ZDR: is there somewhere in the Claude Console that shows it?**

*I inherited our Claude Platform setup from a colleague who left. The prerequisites for splitting end-customer traffic by workspace mention Legacy ZDR, and nobody here remembers whether we have it.*

You can find out yourself. Open the Data retention page in the Claude Console at platform.claude.com/data-controls/retention and look at the setting of a new workspace. That setting is the indicator: an organization without Legacy ZDR (zero data retention) has workspaces with standard data retention. If the page has a dropdown menu at the top, select the workspace there. Should it turn out that you lack Legacy ZDR, talk to your Anthropic account team about getting it before you separate traffic.